`ResultsStreaming` makes no promise about ordering: in the Anthropic C# SDK it can yield the results of a Claude message batch in any order. The first item out of the stream is therefore not necessarily the answer to the first request submitted. Each item carries `item.CustomID`, the value that was assigned to `CustomID` on the request, and that value is what ties an answer back to its request.

```csharp
await foreach (var item in client.Messages.Batches.ResultsStreaming(batch.ID))
{
    Console.WriteLine($"Result for request {item.CustomID}");
}
```